The Plugin Developer Toolkit (plugin-dev) loads its skills automatically in response to questions about building Claude Code plugins. Three example questions are "how do I create a PreToolUse hook?", "how do I set up an MCP server?" and "what's the best plugin structure?". Asking a question like these brings in whichever of the toolkit's 7 specialized skills is relevant to it.